**Our Express app mounts `.json()` body parsing globally, and we're adding a Managed Agents webhook route. Will that cause trouble?**

Yes. Anthropic HMAC-signs each Managed Agents webhook delivery, and the check depends on the exact bytes of the body. Frameworks that re-serialize JSON, including Express `.json()` and Flask `.get_json()`, change those bytes and break the MAC, so verification fails even with the correct secret.

Your webhook route has to give the raw request body to the SDK's `beta.webhooks.unwrap` binding. For comparison, the Python SDK with Flask looks like this:

```python
event = client.beta.webhooks.unwrap(
    request.get_data(as_text=True),  # raw body
    headers=dict(request.headers),
)
```

You lose nothing by skipping the framework's parser on that route, because `unwrap()` returns the parsed event after verifying it.